Dana manages construction sites and spends mornings at her desk and afternoons in the field. Her habit has been to copy Claude's half-finished work into an email to herself before leaving, so that she can read it on her phone.

With the new unified Claude experience, she can drop the email step, because work moves across devices. Dana can start a task in the Claude desktop app, such as building a materials schedule, and pick it up later on web or mobile. Longer tasks run in an isolated cloud environment managed by Anthropic.

The experience is available on Enterprise plans, where admin settings call it Chat and Cowork unified. Her organization needs two capabilities on for it: Chat, and Cloud code execution and file creation.